**Asking OpenShell for network access after a denial**

An agent whose request NVIDIA OpenShell has blocked asks for access by submitting a JSON proposal. The top level states the purpose in an `intent_summary` string and lists the changes in an `operations` array. Every change is an `addRule` entry that pairs a `ruleName` with a `rule` object made of `name`, `endpoints` and `binaries`; a binary is identified by its `path`:

```json
"binaries": [
  {
    "path": "/usr/bin/gh"
  }
]
```

This layout is the one shown in `policy_advisor.md`, the OpenShell policy advisor guide, which the self-hosted sandboxes example in anthropics/claude-quickstarts carries unmodified from OpenShell v0.1.2.